**Am I right that the Metricool plugin for Claude can tell me how my accounts did over roughly the past month and what to work on?**

That's right. The Metricool Social Media Management plugin includes a skill called `metricool-insights`, which reports how your accounts are doing in Metricool. It reads the last 30 days of every connected network. The report opens with the whole brand at a glance, then names the best post and the one thing to fix first. The window is 30 days and the coverage is the networks that are connected. The plugin comes from Metricool Software S.L. and is listed in the Claude marketplace.